A workspace ID starting with `wrkspc_` appears in the example response of the Claude API's Update API Key endpoint as `workspace_id`, next to `type: "workspace"`, inside the `scope` field. A user ID appears in two places. It is the `id` (prefix `user_`) beside `type: "user"` under `created_by`, and it is the `user_id` beside `type: "user_actor"` under `principal`. The value `"user"` also stands alone as `key_type`. All four fields belong to the returned `APIKey` object.